**Q: Is connecting a customer's Bedrock project to their Anthropic user profile an AWS operation or an Anthropic one? I can't tell which side to call.**

Both sides are involved. For Enterprise Frontier Safeguards (EFS) on Amazon Bedrock, a platform links an end customer's project to their user profile in two calls. The first goes to AWS and returns a new application token for the project:

```bash
aws bedrock start-trusted-access-program-project-application \
  --program-identifier anthropic-efs \
  --project-identifier "$PROJECT_ID" \
  --region us-east-1
```

The response's `applicationToken` lasts about an hour. The second call goes to Anthropic: send that token as `application_token` to `/v1/user_profiles/{profile_id}/providers/aws/bedrock_workspaces`, using the beta header `anthropic-beta: user-profiles-bedrock-workspaces-2026-10-21`. Make the second call while the token is still valid.